**Two routes to a new MCP App project**

Someone starting an MCP App, an interactive UI application built on the Model Context Protocol (MCP), can either assemble the project by hand or let an AI coding agent generate it. Manual setup suits people who are not using an agent or who prefer to understand the setup process. When speed matters most, the quicker route is an agent that supports Skills, which can scaffold the whole project once it has the MCP Apps skill, named `create-mcp-app`.